An instructor preparing a lecture on agent design needs a simple way to explain the different places where an agent's knowledge can live. Anthropic's "Agents that remember" workshop from Code with Claude 2026 offers one for Claude Managed Agents: it lines up three primitives on a spectrum that runs from "cheap, live" to "batch, distilled".

At the cheap, live end is the session, an isolated context in which nothing persists, so something told in one session is gone in the next. In the middle is the memory store, a persistent filesystem that the agent reads and writes across sessions. At the batch, distilled end is Dreaming, which reads transcripts and writes a new store, giving consolidated recall. The workshop builds them up in that order: an amnesiac baseline first, then a live store, then a dream.